To keep track of what a session is doing on a self-hosted Claude Managed Agents server, read the session's event stream. To get work to your workers, have them poll for it. An application that waits for an incoming notification from the server receives nothing, because webhook notifications are a hosted-service feature that a self-hosted server doesn't send.